# Migration plan: replacing an aging machine under a Claude Enterprise MCP tunnel

**Goal.** A Claude Enterprise MCP tunnel runs on two Docker Compose hosts. One is the first host (the one set up first), and the other is an added host on hardware that is due for replacement. A tunnel moves by gaining an install of the tunnel stack in the new location, after which the old install is removed.

**Capacity.** Each host runs one tunnel client, and the tunnel allows at most three across all installs. The overlap period has exactly three.

**Preconditions.** The new machine meets the Docker Compose prerequisites, including its IP allowlist entry and outbound connections. Check whether it already runs a tunnel stack from a directory named `mcp-tunnel`. If it does, use another install name, because the same name replaces that stack's containers and can overwrite its files.

**Sequence on the new machine**

1. Prepare the deployment directory and its `.env` file, with the values taken from the first host's file. The directories are created like this:

   ```bash
   mkdir -p mcp-tunnel/config && cd mcp-tunnel
   sudo install -d -m 0700 -o 65532 -g 65532 data
   ```
2. Copy the first host's files.
3. Protect the TLS files.
4. Store a connect token.
5. Run `docker compose up -d`.

Setup and renewal scheduling are not run on this machine.

**Exit criterion.** Check the new host's connection, then send tool calls through the tunnel until the `mcp-proxy` log on the new machine shows `request completed` with status `200` or `202`. The same line in another host's log doesn't meet the criterion.

**Last phase.** Remove the install on the old machine, leaving the tunnel and its connectors in place.